Two-step verification by text message and the phone verification done at sign-up are separate things in Claude. Phone verification is the step a person completes when creating a Claude account. Two-step verification is a setting turned on in a web browser under Settings > Account, and it asks for a texted six-digit code at each email, Google, or Apple sign-in. It is available on Free, Pro, Max, Ultra, and Team plans, but not in Enterprise-plan organizations or those requiring single sign-on (SSO).